Part of the usage in a Claude Code session can come from brief background requests that you didn't type. They run on whichever model the session uses, consist largely of reads from the conversation's prompt cache along with a few output tokens, and are counted against plan usage limits or API costs. One such request is made for each next-prompt suggestion. To disable the feature, turn off **Prompt suggestions** in `/config`, set `promptSuggestionEnabled` to `false` in your settings file, or set this variable, which takes precedence over the setting:

```bash
export CLAUDE_CODE_ENABLE_PROMPT_SUGGESTION=false
```